Someone using Claude Fable 5, Fable 5.1, or Fable 5.2 can see a request blocked even when the typed message itself was harmless. The trigger may sit in a file, a web search result, connector content, or memory, because everything the model reads gets inspected along with the message. Most blocked requests may then be answered by a less capable Claude model, which is known as falling back, while certain ones are stopped with no replacement answer. The automated safety checks behind this behavior run on each request and are called classifiers.